Two prompts ago, Marcus asked Claude Code to tidy the styling on his bakery's online ordering page, and Claude headed down a path he doesn't like. He has since been typing "undo that" and "no, put it back how it was," and each message adds more confusion.

Rewind in Claude Code spares him from prompting his way back out. Every user prompt creates a checkpoint, a point in the session that can be reverted to, so one exists for the styling request he regrets. To open the rewind menu, Marcus makes sure the prompt is empty and double-taps Escape. From that menu he can roll back the code, the conversation, or both together, and then try again with a clearer request.